"I have eight slides and no story," a freelance interior designer tells her assistant. She has photos of a kitchen renovation for a swipe-through Instagram post, but the order feels random, the slides look unrelated, and the last one simply stops.

Her problem matches `instagram-carousel-storyboard`, a skill in the Claude marketplace plugin Instagram Posts Skills - Automations.app. A carousel is a post made of several slides, and the listing says this skill plans or revises an Instagram static-image carousel. It covers the sequence, slide-by-slide copy, visual system, continuity, payoff and a clear next step. Each complaint lines up with one of those items: the random order with sequence, the mismatched look with visual system and continuity, and the abrupt ending with payoff and next step. Since the skill revises as well as plans, her existing eight slides can serve as the starting point.